Dashboard-based evals and long tail evals are the two kinds of offline evals (question/answer pairs) that Anthropic deploys for its analytics agent, according to its data team's June 3, 2026 article. Claude auto-generates the dashboard-based ones, humans then validate them, and they cover the most common stakeholder questions. For long tail evals, Claude is fed business context such as roadmaps and table docs and generates plausible questions across the rest of the domain. Every stakeholder correction of the agent in a thread is also harvested as a candidate eval.